Mei's company already runs an authorization server, and she has to teach her remote MCP server to tell good access tokens from bad ones. In v2 of the MCP TypeScript SDK she writes an `OAuthTokenVerifier`, the object passed to `requireBearerAuth`. Its `verifyAccessToken` method checks the token by JWT verification or token introspection against the authorization server and returns an `AuthInfo`:

```typescript
const verifier: OAuthTokenVerifier = {
  async verifyAccessToken(token): Promise<AuthInfo> {
    const claims = await verifyWithYourAuthServer(token);
    if (!claims) throw new OAuthError(OAuthErrorCode.InvalidToken, "Unknown or expired token");
    return {
      token,
      clientId: claims.clientId,
      scopes: claims.scopes,
      expiresAt: claims.exp,
      resource: new URL(claims.aud)
    };
  }
};
```

`verifyWithYourAuthServer` is a placeholder for her own check. An unknown or expired token throws `OAuthError` with `OAuthErrorCode.InvalidToken`. `expiresAt` is required, because tokens without an expiry are rejected, and `resource` is a URL built from the token's audience.